The `request-id` from a failed API response is one of two items to include when asking for support with Claude in Amazon Bedrock, the offering on the `bedrock-mantle` endpoint. The other item is your AWS account ID. Send both to AWS Support or to your AWS account team, which are the contacts for this product.